`anthropic.MessageNewParams`, the request struct for the regular `client.Messages.New` method in the Anthropic Go SDK, accepts either variant of the `Container` union. `OfContainers`, which loads Agent Skills, is non-beta. `OfString`, which passes a bare container id when no skills are in use, is non-beta as well.

```go
var params anthropic.MessageNewParams

params.Container = anthropic.MessageCreateParamsContainerUnion{
    OfContainers: &anthropic.ContainerParams{Skills: skills},
}
// or, without skills:
params.Container = anthropic.MessageCreateParamsContainerUnion{OfString: anthropic.String(id)}
```

A request with skills must also declare a code execution tool.